The `claude-runner-direct-api` NetworkPolicy gives Claude Code self-hosted runners on Kubernetes direct access to the Anthropic API alongside the self-hosted Agent Proxy (public beta), and deleting it is the first step in closing that access. Also remove the `direct-api` label and the `api.anthropic.com` hosts entry from the runner's pod template. Connections that were already open can stay up after the policy is gone. To cut them, replace the runners that the policy covered.